A cookbook editor's assistant runs the `ant` command-line tool to draft ingredient notes. He passes `--google-cloud-base-url`, and his shell has `GOOGLE_CLOUD_PROJECT` exported, yet the tool isn't using Claude Models on Google Cloud (Anthropic managed).

Neither setting switches the CLI over, alone or together. The `ant` CLI uses this offering when at least one of three settings is present:

* Project ID: `--google-cloud-project`
* Workspace ID: `--google-cloud-workspace-id`
* Location: `--google-cloud-location`

He can add the project and workspace flags, or export the variables that the CLI picks up:

```bash
export ANTHROPIC_GOOGLE_CLOUD_PROJECT="my-project-id"
export ANTHROPIC_GOOGLE_CLOUD_WORKSPACE_ID="wrkspc_01AbCdEf23GhIj"
```

He should also update the CLI to the latest version. A version without support for this offering ignores the `ANTHROPIC_GOOGLE_CLOUD_*` variables, then either sends the request to the Claude API with another configured credential or fails with an authentication error.